An unannotated Kubernetes service account does not shut a Google Kubernetes Engine (GKE) pod out of the Claude API. Workload Identity Federation (WIF), which swaps a workload's identity token for a short-lived Claude API access token, also works when the pod has no Google service account bound to it. In that case the pod uses a projected `serviceAccountToken` volume, and the issuer is no longer `accounts.google.com` but the OIDC (OpenID Connect) issuer belonging to that single cluster, `https://container.googleapis.com/v1/projects/PROJECT/locations/REGION/clusters/CLUSTER`. This approach is the WIF with Kubernetes pattern.